An engineering manager, Dana, gets three automation requests in one week. One engineer wants a nightly repository review that finishes while everyone's laptop is shut. A second needs recurring work on files stored on her own computer. A third wants something repeated in the terminal session he has open.

Claude Code has three ways to schedule work, one for each request:

- **Cloud scheduled tasks**, formerly routines, run in the cloud and keep working when the laptop is closed, so they suit the nightly review. They are in research preview, available on Pro, Max, Ultra, Team and Enterprise plans, and created at claude.ai/code/routines or with `/schedule` in the CLI.
- **Desktop scheduled tasks** run on the user's machine with access to local files, which serves the second engineer.
- **`/loop`** schedules local tasks within an open CLI session, also on the machine, which serves the third.